Model Revenue, Step 2 of the financial modeling task (Task 2) in the initiating-coverage skill, has Claude break a company's revenue down in three ways. Part A is revenue by product or category, at 20-30 rows. Part B is revenue by geography, at 15-20 rows. Part C is revenue by channel, which is built only if applicable to the company. The skill is part of the equity-research plugin in Anthropic's `anthropics/financial-services` repository.